Whose credentials does Claude use when it calls a business API through AnythingMCP? The plugin's Claude marketplace listing answers that each call is made with the user's own configured API keys or OAuth tokens. It adds two further points about how calls are handled: they execute within the user's own workspace, and they come with an audit log kept per tool. These are AnythingMCP's own claims about its service.